**Is it correct that setting `Content-Length` in an HTTP hook's headers has no effect anymore?**

Correct, as of Claude Code 2.1.326. That release changed HTTP hooks to ignore two entries in their `headers` setting: `Content-Length` and `Transfer-Encoding`. The request's length comes from its body. If your hook configuration lists either header under `headers`, the value you wrote there is disregarded, so it can't be used to declare a length different from what the body contains. Those are the only two headers that the 2.1.326 changelog entry names as ignored.